Tools on a remote MCP server that must act as the specific person using Claude call for OAuth, where each user signs in with their own account. A shared key can't tell people apart: on Team and Enterprise plans, requests from all members of an organization arrive with an identical key. That makes the static credential (`static_headers`) the wrong basis for working out who the user is.